Conversation history from a local Claude Cowork session lives on the member's own computer, yet an admin on a Claude Enterprise plan can still retrieve it. The route is the Compliance API. Retrieval is supported, while endpoints for deleting local sessions have not yet been made available. These terms describe Enterprise organizations whose members see Chat and Cowork as separate options.